`max_tokens` sets the output limit of a Messages API request, and the code examples in the Claude Opus 5.6 migration guide keep it low. The Python example below uses 4096. That figure shouldn't be carried into a project unexamined: revisit the limit whenever one of these examples is copied.

```python
response = client.messages.create(
    model="claude-opus-5-6",
    max_tokens=4096,
    messages=[
        {
            "role": "user",
            "content": "Analyze the trade-offs between microservices and monolithic architectures",
        }
    ],
    output_config={"effort": "medium"},
)
```